A support engineer comes out of a customer call with six bugs to file and wants to enter them quickly, one after another. The Canopy build plan describes a form suited to that: the create-issue modal. The plan is `prompts/canopy/BUILD_PLAN.md`, a specification for a JIRA-like app in Anthropic's archived repository anthropics/riv2025-long-horizon-coding-agent-demo.

The modal is an overlay 500px wide. Its issue type dropdown offers Story, Bug, Task and Sub-task. The summary input is required and receives focus automatically, and priority defaults to Medium. Alongside the "Create" and Cancel buttons is a "Create another" checkbox, and Cmd+Enter submits the form. If the summary is missing, validation errors are shown inline. The engineer would choose Bug, tick "Create another", type a summary and press Cmd+Enter.